A travel startup's developer, Lucía, notices that her itinerary agent pulls in enormous web pages. One sprawling city guide fills much of the agent's working context when a modest portion would do.

The built-in `web_fetch` tool in Managed Agents has a setting for this. Its override accepts an optional `max_content_tokens`, an int32 number or null, which caps the tokens of fetched text content included in context per call.

```json
{
  "type": "agent_toolset_20260401",
  "configs": [
    {"name": "web_fetch", "max_content_tokens": 8000}
  ]
}
```

The figure 8000 is Lucía's own choice. The cap does not apply to binary content such as PDFs, so a tourist-board brochure fetched as a PDF is not limited by it.

She includes the entry in `tools` when calling the Claude API's Create Agent endpoint, `POST /v1/agents`. As a beta endpoint, it needs `managed-agents-2026-04-01` in the `anthropic-beta` header.